**A `wag` vault during an access shutdown**

A vault holding a `wag` credential supplies a workload authorization grant (beta) in self-hosted Claude Managed Agents: the server gets an OAuth access token for the agent so it can call a protected MCP server. Neither the vault nor the credential works as a clean cutoff. After either one is deleted or archived, sessions that are already running carry on calling the MCP server, using some other credential or no credential. The procedure for stopping an agent's access therefore leaves both untouched and starts by removing the MCP server's entries and toolsets from the agent and its subagents.